The scope-and-containment reference of the `ncr-writeup` skill, part of Anthropic's Claude for Manufacturing plugin, places containment "before anyone knows the root cause." Containment, the step of finding and holding suspect parts, exists to stop the damage and does not try to explain it. In the reference's words, "The point is to stop the bleeding, not to explain it," and "A containment plan that waits on a diagnosis is not containment."